`CanStartRawRecording()` is the permission check that a Zoom Meeting SDK bot runs before raw recording in the "Transcription Bot (Linux)" guide of the partner-built Zoom plugin for Claude. The guide states that the bot needs host/co-host status or a recording token. When the check returns anything other than `SDKERR_SUCCESS`, the code logs the error along with that requirement and returns.

```cpp
SDKError can_record = record_ctrl->CanStartRawRecording();
if (can_record != SDKERR_SUCCESS) {
    std::cerr << "[ERROR] Cannot start raw recording: " << can_record << std::endl;
    std::cerr << "Need: host/co-host OR recording token" << std::endl;
    return;
}
```